**Where completed blocks go across several pauses**

Suppose a Claude turn pauses twice, completing blocks each time. The second set of blocks doesn't get a message of its own: it joins the first set. Suppose instead the turn pauses before any block is finished. Then nothing is added, and the resuming request sends `messages` unchanged with the resumption token. Both cases follow one rule of the Claude API's Resumable Messages beta: a single `assistant` message, placed last in `messages`, collects the `content` of all responses in the turn.